Five scientists at a diagnostics startup have messaged Rajiv separately, each asking how to get Claude to find scientific figure templates for an upcoming conference. Rajiv is the Organization Owner on the company's Claude Team plan, and he would like to handle it once for everybody.

He can add the BioRender connector at the organization level, a route available to Organization Owners on Claude Team and Enterprise plans. The steps are:

1. Go to Organization settings > Connectors.
2. Use the Add button to browse all available connectors.
3. Find BioRender and add it for the team.

The connector lets Claude search BioRender's scientific templates, find a person's own and shared BioRender files, and draft figures. Rajiv should tell the scientists that they need an active BioRender account and must log in with their BioRender credentials to authenticate the connection.